# Bug report: cost estimator keeps a Claude Haiku 4.5 constant after a model change

**Component:** an internal Python helper that forecasts the cost of Claude API requests with tools.

**Symptom:** since the service moved from Claude Haiku 4.5 to Claude Haiku 5.5, forecasts include too much tool overhead.

**Cause:** this line in the helper.

```python
TOOL_PROMPT_TOKENS = 496  # our own constant
```

The constant stands for the special system prompt that the Claude API adds by itself when a request uses `tools`. Those tokens belong in the estimate, because they are added to normal input and output tokens in the total cost, beyond the tokens for tool definitions, `tool_use` blocks and `tool_result` blocks. The mistake is treating the size as fixed. The value 496 is correct for Claude Haiku 4.5 with `tool_choice` at `auto` or `none` (588 with `any` or `tool`). Claude Haiku 5.5 takes 286 and 406, so the helper overshoots `auto` requests by 210 tokens and undershoots nothing.

**Fix:** key the count on model and choice. The service also routes some traffic to Sonnet models, so they are included.

```python
# display name: (auto or none, any or tool)
TOOL_PROMPT_TOKENS = {
    "Claude Haiku 5.5": (286, 406),
    "Claude Haiku 4.5": (496, 588),
    "Claude Sonnet 5.6": (285, None),
    "Claude Sonnet 5.5": (286, None),
    "Claude Sonnet 5": (354, 474),
    "Claude Sonnet 4.6": (497, 589),
}
```

`None` marks the two models, Claude Sonnet 5.6 and Claude Sonnet 5.5, that have no listed count for `any` or `tool`. All counts assume at least one tool in the request.

**Follow-up:** compare forecasts with the `usage` metrics in each response, which report input and output token counts for tool use requests as for any other. If web search or code execution is enabled later, the estimator needs their usage-based rates as an additional line, since those charges sit on top of tokens.